Years of saved chats sit in the archive of a library's reading-recommendation bot, all produced by an older setup in which Claude answered without reasoning first. The team is now turning on adaptive thinking in the Claude API and plans a migration that inserts placeholder reasoning entries into each old assistant reply.

No migration is needed. With adaptive thinking, an assistant message that has no thinking block is valid, and that includes history from a model or setting that didn't think. Old replies can go into `messages` just as they were stored.

Placeholders have nothing to offer, since a real thinking block carries a `signature` that the API uses to verify Claude wrote it. New replies can also arrive with no thinking blocks at all. When a reply does include them, the bot should send that response's `content` back unchanged, which is required when returning tool results.